**What to test when HTTP login to the MCP Registry fails**

Ten seconds for the whole request, a body no larger than 4096 bytes, status `200 OK` with no `3xx`, and a public address reachable from Google Cloud: these are the conditions that the official MCP Registry (currently in preview) places on a domain's verification file. Its fetch is an HTTPS `GET` carrying the headers `User-Agent: mcp-registry/1.0` and `Accept: text/plain`, and the body has to be the proof record, `v=MCPv1; k=...; p=...`. A publisher troubleshooting `mcp-publisher login http` confirms each condition first and logs in afterward. The endpoint to verify is `https://<domain>/.well-known/mcp-registry-auth`.